**The `business-pulse` skill**

`business-pulse`, included in the Claude for Small Business plugin, produces a one-page cross-functional business snapshot for SMB (small and medium-sized business) owners. The page includes cash position, taken from the ledger, which can be MYOB, NetSuite, QuickBooks, Xero, or Zoho Books. It also includes sales trend, drawn from PayPal, Square, or Stripe.